**Q: I handle access and testers for our mobile team rather than the builds. Does the Bitrise MCP plugin have anything for groups, testers, or the apps themselves?**

It has tools for each. Bitrise MCP is the Claude marketplace plugin for setting up and managing mobile CI/CD (continuous integration and continuous delivery) on Bitrise, and its listed tools include these six:

- Apps: `create_connected_app` and `delete_app`
- Groups: `create_workspace_group` and `add_member_to_group`
- Testers: `create_tester_group` and `add_testers_to_tester_group`

The names distinguish two kinds of group, workspace groups and tester groups, each with its own creation tool. There are also two separate tools for adding people: `add_member_to_group` for members and `add_testers_to_tester_group` for testers.